Section 5, "Original Creation", of the Anthropic Terraform project's Individual Contributor License Agreement (CLA) v2.2 contains two representations by the contributor. The first is that each contribution is their original creation, with submissions on behalf of others handled in section 7. The second is that their submissions include complete details of any third-party license or other restriction, including but not limited to related patents and trademarks, of which they are personally aware and which is associated with any part of the contributions.